**Three separate questions about a vaulted key**

What can the key do, where can it be used, and in which part of a request does it appear? In Claude Managed Agents (beta), the issuing service decides the first, so trim permissions there to what the agent needs: whatever the key allows, the agent can do. Sandbox code can use it on each host the credential allows, which answers the second. Only the third is settled by restricting `injection_location` to headers, a safer choice because content the agent has read often ends up in request bodies.